A tool-selection score rose from 14 of 30 questions (47%) to 26 of 30 (87%) with no change of model, after six thin tools with one-line descriptions were replaced by three consolidated tools with rewritten definitions. Both runs used an identical set of questions on Claude Sonnet 5 (`claude-sonnet-5`), and newer models may give different results. The numbers came from a Claude Academy demo on tool use with the Claude Messages API, recorded in September 2026, which followed the fictional consultancy Meridian.